**An export that stops at 100 people**

Sofia's script exports daily Claude activity for a 2,400-person manufacturer, but the file always ends after 100 employees.

She is reading only the first page from the Claude API's List User Activity endpoint (Claude Enterprise plan, `read:analytics` scope). The `limit` parameter sets results per page; it defaults to 100 and accepts 1 to 1000. Even the maximum cannot hold her whole company, so she also needs `page`, which takes the cursor from a previous response's `next_page` field:

```
GET /v1/organizations/analytics/users?date=2026-05-04&limit=1000
GET /v1/organizations/analytics/users?date=2026-05-04&limit=1000&page={next_page}
```

The cursor is opaque, meaning it is neither a page number nor something to construct. Sofia copies the value from each response into the following request.